No request setting stops adaptive thinking, the mode where Claude determines when and how much to think, on certain Claude API models. Among the Opus models this holds for Claude Opus 5.5 (`claude-opus-5-5`) and Claude Opus 5.6 (`claude-opus-5-6`), and among the Sonnet models for Claude Sonnet 5.6 (`claude-sonnet-5-6`). It also holds for Claude Fable 5 (`claude-fable-5`), Claude Fable 5.1 (`claude-fable-5-1`), Claude Fable 5.2 (`claude-fable-5-2`), Claude Mythos 5 (`claude-mythos-5`), Claude Mythos 5.1 (`claude-mythos-5-1`) and Claude Mythos 5.2 (`claude-mythos-5-2`). Thinking on these nine models is called always on.